**Decision guide: should your MCP App set `ui.domain` in Claude?**

`_meta.ui.domain` is a field on the resource of an MCP App, the interface that an MCP server renders inside a Claude conversation. With the field set, conversations share one sandbox origin. Two questions settle what to do with it.

**Does the app run its own OAuth flow?** If it does, it needs the shared origin, and therefore the field.

**Is the connector remote or local?** Claude checks the field against the connector URL. The only accepted value is `{hash}.claudemcpcontent.com`, where `{hash}` is the first 32 hexadecimal characters of the SHA-256 digest of the full connector URL. A local stdio server has no URL to hash, so `ui.domain` isn't available to it.

| Connector type | What you want | Action |
|---|---|---|
| Remote | A shared origin, such as for the app's own OAuth flow | Hash the exact URL configured in Claude and set the field to the result |
| Local stdio | A shared origin | Deploy the server as a remote connector, then set the field |
| Local stdio | To stay local | Remove `ui.domain` |

An invalid value blocks the whole interface. When validation fails on the web or in Claude Desktop, Claude shows an error in place of the app. For a stdio server, adjusting the hash doesn't help, because there is nothing for it to match. The two fixes there are deleting the field and moving to a remote deployment.